MyBills AI, the Claude marketplace plugin for checking household bills in India, has each user sign in with their own mobile number. According to its listing, a user sees only their own bills. The plugin also saves the bills that a user checks and keeps a history of the ones they have paid, each with its amount, date and time.